**Reviewing a Python verifier for Inference hooks. Which failure cases should it cover?**

For Inference hooks (Claude Enterprise only), return `False` for missing headers, a non-integer or out-of-tolerance timestamp, an undecodable secret, and an empty key, which would let anyone forge a signature. Compare bytes, because `compare_digest` on `str` raises on non-ASCII input. The standard library is enough, and Standard Webhooks also publishes libraries for most languages.

```python
import base64, hashlib, hmac, time

def verify(secret: str, headers: dict[str, str], body: bytes) -> bool:
    lowercased = {name.lower(): value for name, value in headers.items()}
    try:
        message_id = lowercased["webhook-id"]
        timestamp = lowercased["webhook-timestamp"]
        signatures = lowercased["webhook-signature"]
    except KeyError:
        return False
    try:
        signed_at = int(timestamp)
    except ValueError:
        return False
    if abs(time.time() - signed_at) > 300:
        return False
    try:
        key = base64.b64decode(secret.removeprefix("whsec_"), validate=True)
    except ValueError:
        return False
    if not key:
        return False
    payload = f"{message_id}.{timestamp}.".encode() + body
    expected = b"v1," + base64.b64encode(
        hmac.new(key, payload, hashlib.sha256).digest()
    )
    return any(
        hmac.compare_digest(expected, c.encode()) for c in signatures.split()
    )
```